"Report skeleton" is the term for the outline that a preserved-thinking migration write-up follows. The migration finds and fixes edits to already-sent content that invalidate `thinking` blocks on Claude API models such as Claude Fable 5.2. Two things in the skeleton are binding: the sequence of sections, which runs from the scope and other assumptions through to "Next step / approvals needed", and the required table columns, namely the seven in "Causes found". Everything else about the format is left flexible.